**My key reads chats fine. Can it delete them?**

*I have a Compliance Access Key that lists and reads our Claude Enterprise chats. I figured access to the data includes removing it. True?*

Reading and deleting are separate grants. Retrieval through the Compliance API uses `read:compliance_user_data`. Delete chat, Delete file, Delete project document, and Delete project each require `delete:compliance_user_data`, which is granted apart from the read scope at the time the Compliance Access Key is created. A working read therefore tells you nothing about delete permission.

An Admin API key (`sk-ant-admin01-...`) is not a workaround. These scopes are granted only on Compliance Access Keys (`sk-ant-api01-...`) created in claude.ai, and Admin API keys get 403 Forbidden on these endpoints.